**Q: I read that Claude's web search can trim results with code before reading them. Do I have to add the code execution tool to my tools list for that to work?**

You don't. The feature is called dynamic filtering, and it belongs to the Claude API's web search and web fetch tools. Claude filters the results inside the code execution environment, a sandboxed container, before they reach the context window. Code execution is what powers it, but when dynamic filtering runs, the API automatically provisions whatever code execution the request needs. You don't add a `code_execution` entry to your `tools` array for the sake of filtering.